**Does Claude remember what I sent in my previous API call?**

No. The Anthropic API is stateless, which means that neither the API nor Claude stores any of your messages or conversation history. Every request is handled completely independently, and Claude has no memory of the exchanges that came before it. Two calls sent one after the other from the same program are still two unrelated requests. The only conversation context Claude has is whatever you put in the `messages` of the current request. When a later call depends on an earlier question and answer, your code has to include that earlier exchange again.